An agent that restores database backups for a hosting company checks each Claude model before it starts, sees `async_tools.supported` set to `true` in the Models API response, and skips all error handling. One restore request is refused anyway, and the developer suspects that the flag is wrong.

The flag is accurate but narrow. It reports that the model supports async tools, the Claude API feature in which an application replies to a slow tool call immediately and delivers the result later. It doesn't promise that every request with the `wait_20261101` tool or a `tool_result` block with `status: "running"` will be accepted. Two examples of other reasons for rejection are a call that can't be async and an organization that has HIPAA readiness enabled.

The developer should look into both possibilities, and keep a code path that handles a rejected request even on supported models.